A math homework helper once ran on an earlier Claude model, where the developer wrote a classifier that guessed each problem's difficulty and assigned a fixed allowance of reasoning tokens. Now the app targets Claude Opus 4.7, and she asks how reasoning depth is handled there.

Her old approach was extended thinking, the manual `budget_tokens` mode on earlier models. Claude Opus 4.7 uses adaptive thinking, in which the model itself decides how much to think. The developer steers that decision through the effort parameter. On the Claude API, effort for Claude Opus 4.7 defaults to `high`, so a request that leaves it unset runs at that level. Her token-allowance classifier can give way to a choice of effort.